Cowork and Claude Code are the two products exempt from the HIPAA readiness exclusion in Anthropic's Compliance API. In an organization that has HIPAA readiness enabled, local sessions (sessions on users' machines) from any product other than those two are left out. The exemption concerns this one rule only. Other exclusions still apply, for example the one for local sessions where zero data retention is in effect.